`doc:`, `Anthropic::ArrayOf[T]`, `Anthropic::EnumOf[:a, :b]` and `Anthropic::UnionOf[T1, T2]` are the four additional model definition features that the Claude Ruby SDK supports for structured outputs, the Claude API feature in which a response follows a JSON schema. The `doc:` keyword gives a field a description. `ArrayOf` declares an array whose elements have a stated type, with `min_items:` and `max_items:` passed on `required` or `optional` rather than on `ArrayOf`. `EnumOf` restricts a field to listed values. `UnionOf` allows several types and maps to `anyOf`.